**Still deciding whether to keep a new release?**

An operator who has just upgraded self-hosted Claude Managed Agents and hasn't committed to the new release should leave the sandbox API alone for now. This applies to GKE clusters below 1.36.3-gke.1767000, which still serve Agent Sandbox `v1alpha1`. The release upgrade must be complete, and the decision to keep it firm, before the move to `v1beta1` starts. That move upgrades the cluster to 1.36, and GKE can't return to 1.35, which rollback to release 0.16.0 or earlier needs.